After a vendor upgrade, a museum's collections database expects a different kind of authentication. The museum's developer tries to store the new secret for Claude at the same address as before and is told that something already occupies it.

The Claude Tag API, in beta for Claude Enterprise organizations only, keeps such secrets as credentials in a Bundle. It answers `credential_already_exists` (`409`) when another credential there has the same `allowed_hosts` and `path_prefixes`, and names that credential in `error.details.credential_id`.

Since the new credential has another type, the way to replace the old one is to delete it and then resend the request. Two risks come with that. The deletion can't be undone, so the developer should read the existing credential first in case it holds a colleague's secret. The resent request can also still fail with a different error, at which point the old credential is already gone.